The office manager at a three-lawyer practice notices that a community add-on has disappeared from the setup she looks after. She wants to know whether it was removed on purpose and when.

If it was removed with the `uninstall` skill of the Legal Builder Hub plugin, in Anthropic's claude-for-legal repository, there should be a record. That skill tells Claude to log each uninstall by appending an entry to `install-log.yaml` with action `uninstall` and a timestamp. The stated reason is to keep the audit trail intact. The file is located here:

```
~/.claude/plugins/config/claude-for-legal/legal-builder-hub/install-log.yaml
```

She can open it, look for an entry with action `uninstall`, and read the timestamp to learn when the removal happened.